An Ubuntu or Debian user who wants Claude's desktop app to stay current through ordinary package updates should add a signed package source and install from it. Three commands download the key, register the source, and install the app:

```bash
sudo curl -fsSLo /usr/share/keyrings/claude-desktop-archive-keyring.asc https://downloads.claude.ai/claude-desktop/key.asc
echo "deb [signed-by=/usr/share/keyrings/claude-desktop-archive-keyring.asc] https://downloads.claude.ai/claude-desktop/apt/stable stable main" | sudo tee /etc/apt/sources.list.d/claude-desktop.list
sudo apt update && sudo apt install claude-desktop
```

The app then starts from the applications menu or with the `claude-desktop` command, followed by a sign-in. That source is Anthropic's apt repository, the highly recommended route for Claude Desktop on Linux, which is in beta.